On a used-car marketplace, the price filter is a slider with two handles. A developer's shopping agent has element references for both handles, and he expects to say "drag this element onto that one."

Dragging in the browser use tool (`browser_toolset_20260801`) on the Claude API doesn't work that way. The drag-related members take a `CoordinateTarget`, a position in the viewport, and never an element reference:

- `left_click_drag` presses at `from`, drags to `target`, and releases.
- `left_mouse_down` presses and holds the left button, and pairs with `left_mouse_up`, which releases it, for a custom drag.
- `mouse_move` moves the pointer to a coordinate.

For a straight slide of one handle, `left_click_drag` is enough, so a supported model such as `claude-opus-5` sends two coordinates. The developer's browser code should check them against the viewport, since the API doesn't enforce input bounds.